**Can I turn thinking off on Claude Opus 5.6?**

*My requests are simple, so I figured I'd send `"thinking": {"type": "disabled"}` to Claude Opus 5.6, maybe with a low effort setting. That should work, right?*

It won't. Thinking is always on for Claude Opus 5.6, Claude Sonnet 5.6 and Claude Opus 5.5. On these three models the Messages API returns a 400 for `{"type": "disabled"}` whatever effort level accompanies it, so lowering the effort does not make it valid. Sending a thinking budget (`budget_tokens`) fails with a 400 as well.

Two forms are valid, and they mean the same thing: leave `thinking` out of the body, or send `"thinking": {"type": "adaptive"}`. To change how deeply the model thinks, set `output_config.effort`.